**A conversation between two engineers about a research agent on Opus 5.5**

"Our agent compacts whenever the token count crosses a line," Priya said. "It summarizes the old part, keeps the last eight turns word for word, and sends them to the Claude API. Opus 5.5 has preserved thinking, so replayed `thinking` blocks are verified against the history before them. What do we have to change?"

"First the timing," Marek answered. "Your trigger can fire while a `tool_use` is waiting for its `tool_result`. Never compact there. That assistant turn must go back with its thinking whole."

"And the eight turns?"

"If the client does the compaction, remove their `thinking` and `redacted_thinking` blocks. Leave the text and the tool calls. Since your window rolls, you give up that reasoning at every compaction."

"Is there a version that avoids rewriting history?"

"The beta `compact-2026-09-04`, on-demand compaction. It offers an append-only form for keep-tail compaction and also for background compaction. It is limited to certain models and platforms, so verify ours, then measure it against the strip."

Priya pointed at another trace. "Here a connector re-listed its tools halfway through, and the `tools` array changed."

"The set of tools is part of what each block's signature records, so that counts as an edit. A second beta, `inline-tools-2026-09-15`, has an append-only form for it. It covers connectors that re-list, tools the agent learns about mid-session, and changes to a tool that keeps its name. Check platform availability for that one too before we plan around it."